To save an operating partner from relitigating the same ideas every quarter, a "What we're NOT doing" list records AI opportunities that looked good on paper but failed a gate. It shares a single page with the portfolio's top 5 opportunities (each with owner and 30-day first step), 2-3 replay playbooks covering several companies at once, one-line Go or Wait calls per company noting what unblocks each Wait, and aggregate EBITDA contribution divided into Year 1 quick wins and Years 2-3 scale. That five-part page is the output of `ai-readiness`, a private-equity skill in Anthropic's anthropics/financial-services repository.